A principal investigator sees that every part of her protocol has been generated and asks whether she can start enrolling patients. The clinical trial protocol skill in Anthropic's life-sciences repository on GitHub treats the document as unfinished at that point. The notes in its example metadata for `waypoints/02_protocol_metadata.json`, which Claude is told to update in Step 4, include these entries:

```json
{
  "notes": [
    "DRAFT for planning purposes",
    "Requires biostatistician review",
    "Requires clinical expert review",
    "Requires IRB approval",
    "Requires FDA feedback"
  ]
}
```

The same notes record "All sections (1-12) generated" and "Sample size calculation completed", so the draft label applies even after all drafting and the calculation are done. The investigator's protocol still needs review by a biostatistician and a clinical expert, approval from an IRB (Institutional Review Board), and feedback from the FDA.